**`message` entries in `BetaIterationsUsage`**

A `message` entry in `BetaIterationsUsage`, the per-iteration token usage array of the Claude beta Messages API, represents a model sampling iteration, such as one turn of a server-side tool use loop. These entries support two tasks. A developer can calculate the context window size from the last `message` entry, and can follow how tokens accumulate across server-side tool use loops. An entry of this kind is recognized by its discriminator:

```json
"type": "message"
```